"No, I'm not paying to find out what I'm paying," replies the owner of a car-wash booking bot when the `/claude-api cost-optimize` workflow proposes a measurement run. The bot's history offered no cost per booking, so a paid baseline run on the Claude API was the next option, and that run needs the developer's approval.

Refusing the spend does not stop the cost pass. The baseline cost per task is estimated instead, from two inputs that cost nothing: the project's code, and any bill figure the owner can read off the Console. The resulting number is labeled an estimate in the report, so nobody mistakes it for a measured value. Work then continues with profiling and ranking the available savings, using that labeled estimate as the baseline.